A conversation's original account is where it should stay on Claude Opus 5.6, with a linked account as the permitted alternative. This step is for anyone who uses several accounts and is migrating Messages API code from Claude Opus 5.5, 5, 4.8, 4.7, 4.6, 4.5, 4.1, or Claude Sonnet 5. It isn't among the steps for Claude Sonnet 5.5 or Claude Sonnet 5.6.